**A check to make before choosing a surface**

Fit is not the only question when deciding how to build a large job or an agent with Claude. The platform that a developer works on can rule an option out, however well it suits the task. The product that calls for this check is Claude Managed Agents, currently in beta: first verify that the platform in use offers it, and only then plan a build around it.